**`@dataclass` and `TypedDict` types in the Python Agent SDK**

`@dataclass` and `TypedDict` are the two kinds of types in the Python Agent SDK, and they are read differently. Dataclasses, including `ResultMessage`, `AgentDefinition` and `TextBlock`, are object instances at runtime and support attribute access. `TypedDict` classes, including `ThinkingConfigEnabled`, `McpStdioServerConfig` and `SyncHookJSONOutput`, are plain dicts at runtime, so their values are reached by key.

```python
msg.result               # ResultMessage is a dataclass
config["budget_tokens"]  # ThinkingConfigEnabled is a TypedDict
```